**How to hide your home directory from sandboxed commands in Claude Code and keep the project readable**

1. Open the project settings file, `.claude/settings.json`. The location matters because Claude Code resolves a `.` entry to the project root in project settings, while in user settings (`~/.claude/settings.json`) the same entry means `~/.claude`.

2. Deny reads of the home directory and re-open the project:

```json
{
  "sandbox": {
    "filesystem": {
      "denyRead": ["~/"],
      "allowRead": ["."]
    }
  }
}
```

Here `denyRead` limits what sandboxed commands can read under `~/`, and `allowRead` makes the project an exception.

3. Add further exceptions where they will count. `allowRead` can go in any settings file, but project and local settings have limits. In those files, Claude Code ignores an entry for a credential location that is hidden by default, and it ignores an entry for a path inside such a location.

4. Check for stricter settings. Claude Code normally merges `allowRead` entries across the settings files the session loads, but not when `allowManagedReadPathsOnly` is set, since that key honors only entries from managed settings. It also leaves out entries from repository settings while `permissions.blockReadsOutsideWorkingDirectories` covers sandboxed commands.

5. If you also block files by pattern, consider what the pattern can match. A wildcard `denyRead` entry such as `~/**/.env` applies to directories as well as files. When it matches a directory, Claude Code blocks sandboxed reads of that directory's contents too.